`ACTIONS_ID_TOKEN_REQUEST_URL` holds the address that a GitHub Actions job calls to receive an identity token. The runner exposes it inside the job together with `ACTIONS_ID_TOKEN_REQUEST_TOKEN`, which is sent in an `Authorization: Bearer` header. The job needs the `id-token: write` permission. The response's `value` field contains the JSON Web Token (JWT) that Workload Identity Federation exchanges for Claude API access, so the step extracts it with `jq -r .value` and saves it.

```yaml
- name: Fetch GitHub OIDC token
  run: |
    curl -sS -H "Authorization: Bearer $ACTIONS_ID_TOKEN_REQUEST_TOKEN" \
      "$ACTIONS_ID_TOKEN_REQUEST_URL&audience=https://api.anthropic.com" \
      | jq -r .value > /tmp/gha-jwt
```